**Q: I set `"disableClaudeAiConnectors": false` in my project's `.claude/settings.json` to get connectors back for this repo. Shouldn't that override the `true` in my user settings?**

Not for this key. In Claude Code, `disableClaudeAiConnectors` turns off the claude.ai MCP connectors that Claude Code fetches itself, and a `true` in any settings file applies. A project-level `false` can't override a `true` in user settings (`~/.claude/settings.json`) or in managed settings. The value `false` behaves the same as leaving the key unset: Claude Code fetches your connectors unless another settings file, or the `ENABLE_CLAUDEAI_MCP_SERVERS` environment variable, turns them off. The `true` in your user settings has to be removed before the connectors return.